A chief revenue officer asks how much of the whole year's pipeline Common Room brought in. Rep action rows can't be filtered by account, contact or domain, so whole-funnel attribution isn't possible yet. The roi-attribution skill in the partner-built Common Room plugin gives Claude path C for this question.

Path C puts outcomes by month beside activity by month. The activity comes from `records` grouped by `["month"]`, filtered with the `repMetrics` agreed as sourcing actions, and the comparison is labelled "correlation, not attribution". Because these counts include failed and in-progress sends, Claude calls them attempts, not successful actions. If the CRM has a lead-source field, it may appear as the customer's own channel label but never as Common Room attribution. Claude also offers path A, the account-level domain match, on the top play.